**Avoiding an early start with no spend limit**

An admin who wants a spend limit in place before Claude starts committing fixes to pull requests should click **Not now** when asked what Claude does on newly added repositories. The repository stays in the list. That question appears on the Claude Ship page in claude.ai's organization settings when the **Repositories** table is still empty. Its default choice is billed **Code review**, and its **Steward** choice enables PR Steward for both the organization and the added repositories ahead of any limit.